Choosing a Claude model for desktop automation on Amazon Bedrock (not the bedrock-runtime platform, which has a different list) means picking from twelve. Ten have available status in the Messages API: Claude Fable 5.1 and 5, Claude Mythos 5.1 and 5, Claude Opus 5.5, 5, and 4.8, Claude Sonnet 5.5 and 5, and Claude Haiku 5.5. The remaining two, Claude Haiku 4.5 and Claude Opus 4.7, are the only beta entries. These statuses describe the computer use tool, which provides screenshot, mouse, and keyboard control.